**Q: We rolled out Cowork and I'm curious how much people really use it, including those background agent runs. Which numbers should I pull?**

Read `cowork_metrics` on each row of `GET /v1/organizations/analytics/users`, which reports a user's Cowork activity. The call requires a Claude Enterprise plan and an API key with the `read:analytics` scope.

Background agent work shows up in `dispatch_turn_count`, the number of Dispatch turns completed. `action_count` gives the tool actions completed in Cowork sessions. For connectors there are two fields: `connectors_used_count` is total connector invocations, while `distinct_connectors_used_count` is how many different connectors were used. That distinct count is approximate in date-range mode (requests using `starting_date`), with typical error under 2%, and is null on aggregated rows where a distinct count cannot be computed.